`client.endpoints.*` is the route for API calls in a running Zoom Rivet app:

```text
client.endpoints.*
```

These are the typed REST wrappers on a Rivet module client. Event-driven actions take a different path and run through callback handlers. The rivet-sdk skill in the partner-built Zoom plugin describes the two together as step seven of the Rivet lifecycle, processing API calls and events.